File upload and manual workflows are what a clinic falls back on when its environment has no MCP server, meaning a connector, for an outside system such as case management, eDiscovery, document management, regulatory feeds or launch trackers. Where such a server is present, the features that refer to that system make use of it. These external integrations have to come from the user's own environment, because they are not bundled with Claude for Law School Clinics, the `legal-clinic` plugin of Anthropic's claude-for-legal repository.